The build for a language-tutoring backend fails with "cannot find symbol". Its developer pasted a snippet for monitoring Claude calls into a Java class and guessed that every type in it came from one package.

In the Anthropic Java SDK, the types used to configure OpenTelemetry tracing are split over two packages. `OpenTelemetryOptions`, `OpenTelemetryContentMode` and `OpenTelemetryRequestOptions` belong to `com.anthropic.core.opentelemetry`. `RequestOptions`, which carries the options of a single call, sits one level up in `com.anthropic.core`. The correct imports are these:

```java
import com.anthropic.core.RequestOptions;
import com.anthropic.core.opentelemetry.OpenTelemetryContentMode;
import com.anthropic.core.opentelemetry.OpenTelemetryOptions;
import com.anthropic.core.opentelemetry.OpenTelemetryRequestOptions;
```

`OpenTelemetryOptions` is passed to the client builder's `.openTelemetry(...)` method. `OpenTelemetryContentMode` supplies values such as `CONTENT`. `OpenTelemetryRequestOptions` is nested inside a `RequestOptions` object when one call needs its own tracing setting, such as a conversation ID.